After two departments merged at an engineering firm, the administrator Rosa needs to change the label on one connected bucket. It is a one-off job, and she would rather paste a command into her terminal than write a program.

A single curl call to the Claude API does it. The beta Update External Storage endpoint renames External Storage, the bucket in the organization's own cloud account that Anthropic writes inference data to. With `EXTERNAL_STORAGE_ID` and `ANTHROPIC_API_KEY` set in her shell, she runs:

```bash
curl https://api.anthropic.com/v1/organizations/external_storage/$EXTERNAL_STORAGE_ID \
    -H 'Content-Type: application/json' \
    -H 'anthropic-version: 2026-10-21' \
    -H 'anthropic-beta: efs-2026-10-01' \
    -H "Authorization: Bearer $ANTHROPIC_API_KEY" \
    -d '{"display_name": "x"}'
```

She replaces `x` with the new name, 1 to 255 characters long. The key travels as a bearer token in the `Authorization` header. This form targets `api.anthropic.com`; Claude Platform on AWS uses a different host and signed requests.